An empty result from a single connected tool calls for Claude to rework the query itself, using wider terms, dropping date filters and swapping in alternate keywords. An empty result from every tool calls for turning to the user with suggested modifications to the query. These two responses are the second and third fallback strategies set out in the `search-strategy` skill of the enterprise-search plugin, which lives in the anthropics/knowledge-work-plugins repository on GitHub.